Element references in Claude's browser use tool (`browser_toolset_20260801`) are tags such as `[ref_2]` attached to each element in `read_page` and `find` output:

```text
link "Getting started" [ref_2]
textbox "Search docs" [ref_3]
```

Claude hands one back as a target like `{"type": "ref", "ref": "ref_2"}`, or as the `ref` parameter of `read_page` to read a subtree. Your executor, the application code that runs browser calls, assigns the references. It also stores the mapping to each underlying node (an accessibility-node ID, a stored selector or equivalent) and acts on that node when the reference returns.